**What keeps a scripted tool call from starting without confirmation**

An agent's script may issue several tool calls, one of which needs your confirmation. That call stays unstarted until you say yes, and the only code forced to wait is code that depends on what the call returns. The mechanism that produces this is the permission policy, which Claude Managed Agents applies call by call when async tools (tool calls made from scripts) are in use. Managed Agents is a beta feature, with the header `managed-agents-2026-04-01`.